# Five misconceptions about the Enterprise Frontier Safeguards eligibility check

Platforms that offer Claude to their customers match each customer against Anthropic's eligibility list before requesting Enterprise Frontier Safeguards (EFS). These beliefs about that check are wrong.

**"Anthropic sees our customer list."** The match happens on your own systems. You run Anthropic's matching script, or you apply the rules from its instructions with your own tools. Neither your customer list nor any customer's name goes to Anthropic in this check.

**"A match equals approval."** A listed customer who has a direct agreement with you is eligible and has nothing to complete with Anthropic, but the listing doesn't give EFS approval. You still create one user profile for the customer, mark it as eligible, and keep its ID with your customer record. A customer who serves Claude to their own customers takes two user profiles.

**"An unlisted customer is out for good."** Ask your Anthropic account team about them. Until Anthropic approves them, they are handled as a customer without EFS.

**"We can show customers the list."** The list is confidential under your Agreement with Anthropic. Its only permitted use is checking eligibility, and it may be shared only with people in your organization who need to see it for that work.

**"Once marked, the Console will tell us it worked."** Anthropic usually decides within seconds and can decline a customer you marked. The Claude Console shows **Pending** or **Rejected**, but an approval produces no display. Retrieve the profile with `GET /v1/user_profiles/{id}` and read `programs.efs`, which is `Programs.Efs` in the C# and Go SDKs.